Picture a Claude API request to Claude Opus 5.6 that hits its `max_tokens` limit in the middle of reasoning. The thinking block in the result has no summary, and the same would happen after a refusal or an error, with or without streaming. Claude Sonnet 5.6 behaves this way too. The cause is that both models use summaries that don't stream: the condensed account of a block's reasoning arrives only after that reasoning ends.